Food bank volunteers chat with a scheduling helper to swap shifts. Its replies lay out each swap clearly, but a coordinator still copies every change into the roster by hand and emails the people involved.

Updating a record and sending an email are actions with side effects: they change something outside the conversation. Claude can describe such actions, but only a tool can perform them, which makes this a case for tool use on the Claude API.

The developer writes a schema for a shift-update tool and another for an email tool, then passes them in the request's `tools` array. When Claude calls one, the response has `stop_reason: "tool_use"` and a `tool_use` block holding the tool name and a JSON object of arguments. The application performs the update or sends the email and reports the outcome in a `tool_result` block on the next request.